**Look-alike pairs in Claude Tag settings**

Three pairs in the Claude Tag API, the beta that Claude Enterprise organizations use to manage Claude in Slack, are easy to confuse.

**`automatic` and `always_awake`**

These are both values of `type` in the `reply_mode` object, which controls how Claude takes part in a channel. Under either one, Claude reads the channel and replies when it can help. The difference lies in whether the reading can lapse. With `automatic`, labeled **Respond automatically** in claude.ai, Claude can stop reading on its own when a channel is quiet or busy. With `always_awake`, labeled **Always awake**, it doesn't stop on its own, although that mode might not be available in a channel.

**`slack_default` and `default`**

Both appear as source types in `sources`, the field that tells which level a setting's value comes from, and both lack an ID field. `{"type": "slack_default"}` points to the organization's Slack defaults, which an organization owner changes in claude.ai. `{"type": "default"}` says that the built-in default is in effect.

**A guest policy change on a channel and on a workspace**

`guest_policy` sets what Claude does while a Slack guest is in a channel, and both levels can store it. The effect on running sessions differs:

| Changed on | Effect on sessions |
| --- | --- |
| A channel | The channel's running sessions can end, including when Set Up Slack Channel makes the change. They end in the background, and the response doesn't wait. |
| A workspace | None ends right away. In a channel that inherits the policy, a session can end on the next message it receives. |